**`AADSTS900144` during Claude Desktop bootstrap sign-in**

*Entra throws `AADSTS900144` when Claude Desktop tries to sign in to our bootstrap server. What's missing?*

Most likely `bootstrapOidc.scopes` is empty. That value is required, and without it Entra ID shows `AADSTS900144`. The same problem can also appear as `invalid_request: scope` from an identity provider.

`bootstrapOidc` is the Claude Desktop key that describes your OpenID Connect provider for the browser sign-in, whose token is then sent as a Bearer token to the bootstrap server. Its `scopes` attribute is a space-separated string. Fill it in with scopes that yield a token whose audience matches what your server validates. In an MDM profile, write `bootstrapOidc` as one JSON string instead of as separate values.